**Design note: tool permissions when plugin marketplaces come from several policies**

In the Enterprise Admin Console for Claude Desktop 3P, **Organization plugin settings** are tool permissions, which a group's permission policy can set. How they resolve for a user in several groups depends on where that user's plugin marketplaces come from, so the two settings are best designed together.

**What decides the marketplace sources.** Policies are ranked, and the highest-ranked one that sets **Plugin marketplaces** controls whether the user also draws on other policies and the organization-wide list. With **Also include the organization’s marketplaces** cleared in that policy, its own marketplaces are all the user gets. With it selected, lower-ranked policies that also have it selected contribute too.

**The ordinary case.** As long as the user doesn't get marketplaces from several policies, tool permissions follow the usual rule: the highest-ranked policy that sets them applies, or else the organization-wide settings.

**The combined case.** Once marketplaces arrive from several policies, the permissions in all of the user's policies apply, with two refinements that work per server:

- When more than one policy sets permissions for the same server, only the highest-ranked of those policies governs that server. A lower-ranked policy's block on one of that server's tools then has no effect.
- When one of the policies supplying marketplaces doesn't set **Organization plugin settings**, the organization-wide permissions apply as well, but only to servers for which none of the user's policies sets permissions.

**Consequence.** Suppose a user gets marketplaces from two policies. The first sets permissions for a tickets server, and the second blocks one tool of that same server. The block is ignored for this user. To make it count, put the block in the first policy, or rank the second policy higher.